**Is there a concrete accession showing how the nextflow-development skill goes from a GEO SuperSeries to a BioProject?**

GSE110004 is the example given in the GEO/SRA data acquisition reference of the nextflow-development skill, which belongs to the bio-research plugin in anthropics/knowledge-work-plugins. It is a SuperSeries, meaning a GEO series that contains multiple SubSeries, and it links to BioProject PRJNA432544.

That link is what the skill's `sra_geo_fetch.py` script relies on: after detecting a SuperSeries, it finds the linked BioProject accession and fetches all SRA runs from that BioProject. For GSE110004, the runs therefore come from PRJNA432544. The same study, a yeast RNA-seq dataset, serves as the reference's complete reanalysis example with nf-core/rnaseq and the R64-1-1 genome.